`availableDisplayModes: ["fullscreen"]`, a list with `fullscreen` but no `inline`, behaves differently depending on access to Claude's side panel, the area next to the conversation. With the side panel, a card appears in the conversation in place of the MCP App view (a rendered instance of the app's UI). In an organization without the side panel, the view appears in the conversation. This TypeScript declares that list with the MCP Apps SDK:

```ts
import { App } from "@modelcontextprotocol/ext-apps";

const app = new App(
  { name: "example-app", version: "1.0.0" },
  { availableDisplayModes: ["fullscreen"] }
);
```